**My agent's conversation has easy turns and hard turns. I'd love to adjust effort as it goes, but won't that throw away my prompt cache?**

Claude Platform has a feature for this case, called per-message effort. It lets you switch the effort level partway through a conversation, and doing so does not invalidate the prompt cache. Effort is the setting that steers adaptive thinking, where the model decides how much to think. On Claude Fable 5.1, adaptive thinking is always on and `effort` defaults to `high` on the Claude API. Keeping the cache valid matters for cost on that model, where cached tokens are read at $0.25 per million compared with $10 per million for base input.